SSRF prevention in SEP-3415, the Model Context Protocol (MCP) Events extension created 2026-10-05, protects webhook mode against server-side request forgery and DNS rebinding, where the server is coerced into requesting internal hosts. The server validates the IP address at delivery time against the IANA special-purpose registries. It then connects to that validated IP while keeping the original Host and SNI, and it follows no redirects. A callback-URL allowlist can be added as an optional measure.